Tunde, a site reliability engineer, opened `~/.claude/keybindings.json` to change his Claude Code shortcuts, and he wanted his editor to suggest valid entries instead of leaving him to guess the layout.

The file is a JSON object with a `bindings` array. Each block in that array names a `context`, meaning the part of Claude Code where it applies, and holds its own `bindings` map of keystrokes to actions. Two top-level fields are optional. `$schema` takes a JSON Schema URL that gives editor autocompletion, which is what Tunde was missing, and `$docs` holds a documentation URL.

```json
{
  "$schema": "https://www.schemastore.org/claude-code-keybindings.json",
  "$docs": "https://code.claude.com/docs/en/keybindings",
  "bindings": [
    {
      "context": "Chat",
      "bindings": {
        "ctrl+e": "chat:externalEditor"
      }
    }
  ]
}
```

Here the single block applies to `Chat`, the main chat input area, and maps one keystroke.